**To be safe, shouldn't my protocol collect every vital sign? I assumed the template in Anthropic's clinical-trial-protocol skill would want them all.**

It advises a narrower approach. Section 8.2, Safety and Other Assessments, of the template in the anthropics/healthcare repository says to "carefully consider which vital signs (if any) should be measured to ensure that only essential data are collected." Its examples of vital signs are temperature, pulse, respirations and blood pressure, and the protocol should include any specific instructions for collecting and interpreting them. For the physical examination, the examples include height and weight, organ systems, and motor or vision assessment. There the writer is asked, if appropriate, to discuss what constitutes a targeted physical examination.